Ingrid edits a trade magazine and handles her mail in Outlook on the web. Her browser is fully up to date and her mailbox access was approved long ago, but Claude cannot open a writer's attached Word manuscript or tighten the reply she is composing. Last week she added an extension that hides advertising on news sites.

That extension is a likely suspect. Some content blockers, such as ad blockers, can stop Claude for Outlook from searching the mailbox, reading attachments, or changing an open draft. They have this effect even in a current browser, so a recent Chrome or Microsoft Edge version does not rule them out.

To fix it, Ingrid turns off the content blocker, reloads the page, and tries her request again. Someone using a desktop Outlook client would restart Outlook in place of reloading the page.